`--use-anthropic-git-proxy` causes a Claude Code self-hosted runner to delete the global git config of the user it runs as, so any credential once stored there is gone when you turn the flag off. The runner then needs credentials that work without a prompt for each git host its sessions use, and github.com counts among them. Ship those credentials in the runner image or use a `checkout` lifecycle hook. Self-hosted environments are a public beta on Team and Enterprise plans.